Any Claude model that Microsoft Foundry can run on Azure infrastructure can run on Anthropic infrastructure too, but many Anthropic-hosted models cannot move the other way. To keep both options open, pick from three Opus models (`claude-opus-5-5`, `claude-opus-5`, `claude-opus-4-8`), three Sonnet models (`claude-sonnet-5-6`, `claude-sonnet-5-5`, `claude-sonnet-5`) or two Haiku models (`claude-haiku-5-5`, `claude-haiku-4-5`). These eight support both Hosted on Azure and Hosted on Anthropic.